**The prefix test before adopting `claude-fable-5-2`**

The prefix test reveals where code alters conversation history that Claude Fable 5.2's thinking blocks depend on. It applies to applications that construct the `messages` array themselves. Run one session with these settings:

```text
model: claude-fable-5-2
beta header: thinking-binding-controls-2026-08-01
prefix_mismatch_behavior: "drop_block"
```

While the session runs, write `input_transformations` to a log. Each entry marked `prefix_binding_mismatch` needs a fix, and all of them should be resolved as part of the migration.